In a support desk assistant that Keiko maintains, the model is following a loaded workflow and asks for a checklist the instructions mention. Her code currently forwards whatever path the model names and hands back whatever arrives.

The Skills extension of the Model Context Protocol (MCP), `io.modelcontextprotocol/skills`, sets a stricter sequence for an active skill with a manifest. The manifest lists each file's URI, SHA-256 digest and byte size, and the host keeps it from the entry used to load the skill.

When the model requests a supporting file, the host first resolves the URI within that retained manifest. It then fetches the file from the originating server with `resources/read` and checks the byte size and digest. Only after both checks pass does the content reach the model, accompanied by its server origin. Keiko's host repeats this for each supporting file requested.